A backend developer at a tutoring company wants the server to hear about each online lesson as it begins and finishes, and about students coming and going. The "Minutes Calculation for Billing" guide in the partner-built Zoom plugin (GitHub repository anthropics/knowledge-work-plugins) handles this with webhooks, which are event notifications posted to the app's own endpoint. For Meeting SDK usage tracking it defines an Express route, `POST /meeting-webhook`, that parses the body with `express.json()`, switches on `event` across four event names, and then replies with HTTP 200. The guide's best practices call webhooks more accurate than periodic API polling.

```javascript
app.post('/meeting-webhook', express.json(), (req, res) => {
  const { event, payload } = req.body;
  switch (event) {
    case 'meeting.started':
      handleMeetingStarted(payload);
      break;
    case 'meeting.ended':
      handleMeetingEnded(payload);
      break;
    case 'meeting.participant_joined':
      handleMeetingParticipantJoined(payload);
      break;
    case 'meeting.participant_left':
      handleMeetingParticipantLeft(payload);
      break;
  }
  res.status(200).send();
});
```